# `--list-stored-auth`

`--list-stored-auth` is an MCP Inspector CLI flag that reports what OAuth state is on disk. It prints an object of the form `{ oauthStatePath, storedServerUrls }`, giving the path of the OAuth state file and the MCP server URLs that have stored auth. The CLI then exits without connecting to a server.

```bash
mcp-inspector --cli --list-stored-auth
```